**Q: I click the fullscreen button in my MCP App and Claude opens a panel next to the chat instead of going full screen. Did I wire something up wrong?**

That's the expected behavior. When a fullscreen request comes from a click or key press inside your MCP App, Claude opens the side panel wherever one exists. The side panel is the web and desktop placement beside the conversation, and the user continues to full screen from it with an icon button at the top of the panel.

The same request behaves differently where the side panel isn't available, which is the case in some organizations and conversations. There it opens your app full screen, as long as Claude offers that mode.